Every attempt by Hana's desktop MCP client to check on a background job comes back with error `-32021`. The job ID is right, and the server is running.

That code means Missing Required Client Capability. Under SEP-2663, the MCP Tasks Extension proposal (Final, created 2026-04-27), servers MUST return `-32021` when a client that has not declared the extension issues `tasks/get`, `tasks/update` or `tasks/cancel`. They MUST also return it when a non-declaring client requests task notifications on `subscriptions/listen`.

A client signals support by including the extension in its per-request capabilities, inside `_meta`:

```jsonc
"_meta": {
  "io.modelcontextprotocol/clientCapabilities": {
    "extensions": {
      "io.modelcontextprotocol/tasks": {},
    },
  },
}
```

Hana's polling code had left this declaration out, so she adds it to her requests. The SEP is preserved as a historical record, and she consults the current MCP specification for any changes made after finalization.